A firmware developer for smart thermostats needs an agent to examine unfinished work on one particular branch. He has three questions: which folder the code lands in, where his GitHub credential goes, and how to name the branch.

Each has its own field on the `github_repository` resource in Claude Managed Agents (beta header `anthropic-beta: managed-agents-2026-04-01`). This resource is an entry in the `resources` array of the raw HTTP `POST /v1/sessions` body. `mount_path` is the path at which the repository is mounted, for example `/workspace/repo`. `authorization_token` holds the GitHub token, shown as `ghp_...`. `checkout` is an object that picks the branch, with `"type": "branch"` and the branch `name`.

```json
"resources": [
  {
    "type": "github_repository",
    "url": "https://github.com/owner/repo",
    "mount_path": "/workspace/repo",
    "authorization_token": "ghp_...",
    "checkout": { "type": "branch", "name": "feature-branch" }
  }
]
```